**How do I give a custom role its own default Claude model?**

Custom role defaults are part of the default model settings for Enterprise plan organizations. To set one:

1. Click the role you want to edit, or create a new role.
2. Open the Models tab and select a model under Default model.
3. Click "Save role."

Until you choose a specific model, a role shows "Organization default." The selection is limited to models the role has access to, so a model outside the role's access can't be picked. After you save, the role's default model takes precedence over the organization default for members assigned to that role.